**I heard MCP sampling got removed from the spec. Is it already gone?**

No, it was deprecated, which is different from removed. Sampling is the Model Context Protocol (MCP) feature through which a server asks the client's language model for a generation, and it was marked deprecated in protocol version `2026-07-28` through SEP-2577. The MCP feature lifecycle policy keeps it in the specification for at least twelve months after that revision's release, and only then does it become eligible for removal.

Twelve months is a minimum rather than a scheduled removal date. During that period, new implementations SHOULD NOT adopt Sampling, and existing ones SHOULD migrate to direct integration with LLM provider APIs.